`maxRetries` adjusts a behavior that the Anthropic PHP SDK already has with no configuration: certain failed Claude API requests are retried up to two times, which makes three attempts in all. The failures covered are:

- connection errors
- timeouts
- 408 Request Timeout
- 409 Conflict
- 429 Too Many Requests
- 5xx server errors

Setting this request option replaces the default of two with another count or disables retries.